To keep instructions apart from customer messages, a developer on a language-learning app has put the persona, subscription details, sample chats and rules all in the system prompt.

Anthropic's customer support guide for Claude advises a different split. Claude works best with the bulk of prompt content in the first `User` turn. The only exception is role prompting, which tells Claude who it is. The guide's Acme Insurance example, built on Claude Opus 5.6, therefore writes its `IDENTITY` string ("You are Eva, a friendly and knowledgeable AI assistant...") separately as the system prompt and omits it from the Python join:

```python
TASK_SPECIFIC_INSTRUCTIONS = " ".join(
    [
        STATIC_GREETINGS_AND_GENERAL,
        STATIC_CAR_INSURANCE,
        STATIC_ELECTRIC_CAR_INSURANCE,
        EXAMPLES,
        ADDITIONAL_GUARDRAILS,
    ]
)
```

For the language app, only the persona stays in the system prompt. Subscription details, sample chats and rules get joined into one string and move to the first `User` turn.